An Owner selecting **Retry**, or a new message reaching a blocked session, returns that session to the queue in a Claude Code self-hosted environment (public beta, Team and Enterprise plans). If one session goes through this repeatedly, the orchestrator's `nack session=` log lines, which report failed spawn requests to Anthropic, hold the error; where the `spawn-runner` hook exited 0, the runner's own log is the one to open. Orchestrators on Claude Code v2.1.318 or later label these spawn requests by setting `CLAUDE_RUNNER_SPAWN_REASON` to `requeued`.